**Design note: federation rules for production and staging on GKE**

*Context.* A team runs an inference worker on Google Kubernetes Engine (GKE) with Workload Identity, in a production project and a staging project. Both call the Claude API through Workload Identity Federation, which exchanges a Google-signed identity token for a short-lived Anthropic access token. A federation issuer tells Anthropic who signs the tokens, and a federation rule states which tokens qualify.

*One issuer.* The issuer `https://accounts.google.com` covers every Google Cloud surface, so the environments are told apart by rules.

*Two rules.* Production and staging each receive their own federation rule. The reason is revocation: the team can withdraw staging's access without touching production's, or the reverse.

*A project condition on each rule.* The workers request tokens with `format=full`. For such tokens on GKE, a rule's `condition` can restrict it to the nodes of a single project. With example project IDs `shop-prod` and `shop-staging`, the two expressions are:

```text
claims.google.compute_engine.project_id == "shop-prod"
```

```text
claims.google.compute_engine.project_id == "shop-staging"
```

*Identity checks.* Each rule also names its worker's Google service account twice: by full numeric unique ID in `claims.sub` and by address in `claims.email`. A token has to satisfy both.

*Rejected alternative.* One shared rule with a wildcard `subject_prefix` was considered and dropped. A Google `sub` is an opaque number without a stable prefix, so a trailing `*` cannot select just these two accounts. It would match arbitrary service accounts across all Google Cloud projects, any of which could obtain a federated Anthropic token.